A developer at a small agency is scripting a batch of short clips made from still photos and needs to know which model entry to call and what it gives up. The QuickDesign skill in the anthropics/claude-plugins-community repository documents Sora 2 Image-to-Video under the slug `sora2-i2v`, with category `video_generate`, provider `kie` and status opt-in.

The skill calls Sora 2 a cinematic single-shot model whose native audio mix is cleaner than that of Seedance, another video model in QuickDesign. It names two gaps. Sora 2 has no reference grammar, meaning labels like `@Image1` that point a prompt at an image, and it has no audio-continuity primitive for holding a voice across segments. The developer passes the slug to the QuickDesign CLI:

```bash
quickdesign cost sora2-i2v -d 8
```